**Our chat UI is backed by Go and renders whatever content blocks come back from Claude. Now that we use the compaction beta, is that still fine?**

Filter out the compaction block before rendering. With compaction on (the Claude API beta `compact-2026-01-12`), a response from `client.Beta.Messages.New` can include a compaction block that carries a summary. That summary can hold secrets, so don't show it to users and don't write it to logs.

To spot the block with the Anthropic Go SDK, loop over `resp.Content` and type-assert each item's `AsAny()` value to `anthropic.BetaCompactionBlock`:

```go
for _, block := range resp.Content {
    if _, ok := block.AsAny().(anthropic.BetaCompactionBlock); ok {
        fmt.Println("compaction block")
    }
}
```

The blank identifier discards the block's value, so this code reports only that the block was present.